**Subagents and parallel work**

Subagents are agents that each take on part of a big task and work in parallel. Splitting a large job across subagents means the pieces proceed at the same time rather than one after another. Claude Academy teaches this technique in its Build with Claude collection, which covers Claude Code, the Claude API, and agents and is located at academy.claude.com/collections/build-with-claude.